**Seeing which External Storage is allowed for safeguards data**

A Workspace Policy can require a Workspace that retains inference data to keep safeguards data in listed External Storage, or in storage bound to its user profile. The list names only storage without a user-profile binding, identified by tagged ID and kept in order. In the Claude Compliance API feed (`GET /v1/compliance/activities`), an `org_workspace_policy_updated` activity shows this rule as `safeguards_storage` with type `required_specific`, and the permitted IDs are in `external_storage_ids`.